The duration given to `--renew-before` is a threshold for `setup renew-cert`, the certificate renewal subcommand for MCP tunnels on Claude Platform (research preview). If the existing server certificate has more than that much validity left, renewal is skipped. The default is `0`, and with it the command always renews, so the two invocations below behave identically:

```bash
docker compose run --rm setup renew-cert --output=dir:/path
docker compose run --rm setup renew-cert --output=dir:/path --renew-before=0
```